# Troubleshooting: 404 and 400 from List Connector Request Requesters

This entry covers failed calls to the Claude API endpoint `GET /v1/organizations/connector_requests/{directory_connector_id}/requesters`, which lists the members who asked for one directory connector. First confirm eligibility: the beta Connectors API serves Claude Enterprise organizations only, and excludes Claude Platform (Claude Console) organizations and those with HIPAA readiness enabled.

## The response is 404

- **The beta header is missing.** Without `anthropic-beta: ce-connectors-2026-09-16`, the API answers as if the endpoint did not exist. Add the header to every request.
- **No current member has asked.** The list holds only current members' requests, and the endpoint returns `404` when there are none for the connector.
- **`organization_id` points outside the key's family.** A `read:compliance_org_data` or `read:org_audit` key created for all of a parent organization's linked organizations may use this query parameter to read a child organization. It gets `404` when the target is not a child of that parent, or when the Connectors API is not available there.
- **The key cannot read other organizations.** Any other key may pass only its own organization's ID as `organization_id`, and naming a different organization returns `404`.

## The response is 400

- **`organization_id` has the wrong format.** The value must be the organization's UUID or its `org_`-prefixed ID. Anything else returns 400.
- **The body carries `too_many_connector_requests`.** This error code comes with HTTP status 400 and is found in `error.details.error_code`.

## Other checks

A key with no organization of its own must always pass `organization_id`, so verify that the parameter is present when you use such a key. The general HTTP errors of the Claude API can also occur on this endpoint.